**`trace_id` and `span_id` on event log records**

`trace_id` and `span_id` are fields on the OTLP (OpenTelemetry Protocol) event log records that the Claude Code CLI emits during a Claude Agent SDK run. With `TRACEPARENT` set, each record's values match your application's trace, so you can join events to spans in your backend. Version matters here: before Claude Code v2.1.212, event records emitted outside an active span didn't carry either field.